A trivia game running on Claude Opus 4.5 needs Claude to play as an opponent and return a single option letter. The developer's current code searches whole sentences for the choice.

Claude Opus 4.5 accepts a prefill in the Claude Messages API on platforms where it isn't retired (it is deprecated on Anthropic-operated platforms). A prefill is a final `assistant` message that Claude continues. Stopping it just before the letter makes the letter come first. In Python:

```python
message = anthropic.Anthropic().messages.create(
    model="claude-opus-4-5-20251101",
    max_tokens=1,
    messages=[
        {
            "role": "user",
            "content": "What is Latin for ant? (A) Apoidea, (B) Rhopalocera, (C) Formicidae",
        },
        {"role": "assistant", "content": "The answer is ("},
    ],
)
```

One letter is all that's wanted, so `max_tokens` is `1`. The response reports `stop_reason: "max_tokens"` because it is ended after a single token. Longer answers call for a higher `max_tokens`.